**Individual CVP grant: how many API keys can I have before the December deadline, and what are the rules?**

One. Until December 15, 2026, the Cutoff Date, an individual with Defense Access in Anthropic's Cyber Verification Program (CVP) is permitted a single API key, and only if three conditions are met. The key must be stored in a password manager or local secrets store. It must never be shared or placed in source code. It must be replaced at least every 7 days. Anthropic may limit the lifetime of API keys under the grant to 7 days, and may disable API keys from the Cutoff Date. By that date, static or long-lived credentials must no longer be used to access the model.